To streamline the review of particular document types, from NDAs to third-party vendor agreements, Mark Pike and other members of Anthropic's legal team store their expertise in files that Claude can reuse. Each file can hold instructions, scripts and resources, and Claude loads it dynamically when a task makes it relevant. These reusable packages of expertise, covered in Anthropic's December 2025 article on its legal team, are called Skills.